The Production Lens lesson in Claude Academy's AI Fluency for Creative Work course makes a claim about how technology affects the costs of creative work. Technology, it says, rarely just reduces or removes the production constraints of Time, Effort and Resources. What it does instead is rearrange them. The lesson's audit exercise reflects this by asking what an AI tool raises, shifts and introduces as well as what it lowers.